**Watching a background workflow from the terminal**

Dynamic workflows in Claude Code run in the background, with a script written by Claude coordinating many subagents. Someone working in the Claude Code CLI can follow those runs interactively and can keep a workflow by saving it with a single keystroke. The command for watching runs is `/workflows`. From the Python Claude Agent SDK, a run is instead followed by streaming it through `query()`.